**My plan: create sessions uncapped, then set limits on the ones that get expensive. Will that work?**

**Answer:** It won't. Claude Managed Agents (beta) does not let you add a budget, meaning a cap on spend, to a session that was created without one. A session that starts uncapped stays uncapped for good.

Removal is one-way too. A session created with a budget can have its cap changed or removed, but after you remove it, you cannot set a new cap on that session.

Make the decision at creation time and set a budget on each session as you create it. The value goes in `max_list_cost.amount` as a string of whole US cents, where `"125"` is $1.25 USD.